Once the application has measured 72°F, that value has to reach Claude Opus 5.6 matched to the call that asked for it. With the Anthropic Python SDK and thinking on, the code picks out each `tool_use` block, wraps the output with that block's `id`, and places the list in a final user message, after the first question and the untouched assistant content. Each wrapper is a `tool_result` block.

```python
# response: the earlier Claude API reply containing the tool call
tool_results = []
for block in response.content:
    if block.type == "tool_use":
        tool_results.append({
            "type": "tool_result",
            "tool_use_id": block.id,
            "content": "Current temperature: 72°F",
        })

followup_messages = [
    {"role": "user", "content": "What's the weather in Paris?"},
    {"role": "assistant", "content": response.content},
    {"role": "user", "content": tool_results},
]
# followup_messages is the messages argument of the second client.messages.create call
```